**Q: I'm setting up managed settings for our Claude Code rollout. What can I configure on the built-in security mod, and where does it go?**

The `sec-default` mod, a plugin built into Claude Code that keeps an organization's policy out of reach of plugins a person installs, takes four administrator options: `allowManagedModsOnly`, `forceHotReloadPrompt`, `allowModsToOverrideDenyRules` and `allowModsToWriteUserSettings`. You set them in managed settings, in the plugin's own `pluginConfigs` entry. That entry is keyed by the id `cc-plugin-sec-default@builtin` and holds the values under `options`. This example turns on the first one:

```json
{
  "pluginConfigs": {
    "cc-plugin-sec-default@builtin": {
      "options": { "allowManagedModsOnly": true }
    }
  }
}
```

The other three options go in the same `options` object.